**Turning an Excel Skills request into a PowerPoint one**

Switching a working Claude API request from spreadsheets to slides takes two edits: a new prompt and a different skill identifier. Everything else in the Python SDK's beta call `client.beta.messages.create` stays put, including the required code execution tool and the beta list:

```python
tools=[{"type": "code_execution_20250825", "name": "code_execution"}]
betas=["code-execution-2025-08-25", "files-api-2025-04-14", "skills-2025-10-02"]
```

In the October 14, 2025 Claude Cookbook Skills tutorial, the identifier changes from `xlsx` to the PowerPoint skill, `pptx`, inside the `container` argument:

```python
container={"skills": [{"type": "anthropic", "skill_id": "pptx", "version": "latest"}]}
```